**Timeline of a Zoom Video SDK Session on iOS**

The preflight runbook for Video SDK on iOS, part of the partner-built Zoom plugin in Anthropic's knowledge-work-plugins repository, sets out the order in which a session should unfold. The stages below follow that order, with its credential and state checks placed where they apply.

**Standing requirement.** The Video SDK app credentials (SDK Key/Secret) are kept server-side.

**Stage 1: initialization.** The app initializes the SDK client or context and registers its event listeners, the handlers that receive the SDK's callbacks. This comes ahead of the token and the join.

**Stage 2: the token.** A session token is generated or fetched from the backend. The runbook expects this to be a backend-generated session JWT.

**Before joining.** By now the session fields must be resolved: `sessionName`, `userName` and the role type.

**Stage 3: joining.** The app joins the session and establishes its media streams.

**Stage 4: the active session.** While the session runs, the app handles participant, media and control events. The runbook gives three pieces of advice on event and state handling that bear on this stage:

- Participant state is keyed by user/session IDs.
- Subscribe and unsubscribe transitions are reconciled for video, audio and share streams alike.
- Reconnect events and device-change events count as first-class state transitions.

In short form, the four lifecycle steps run as follows: initialize and register listeners, obtain the token, join with media, and then handle events.